**Q: Is it `enduserAttribution` or `endUserAttribution`? I copied the first one into our Claude Desktop config in July, and now there's a configuration warning.**

The correct spelling is `endUserAttribution`, with a capital U. Claude Desktop v1.24012.0 (2026-07-21) introduced the key for third-party (3P) deployments as `enduserAttribution`, and v1.25927.0 (2026-08-04) updated it to the corrected spelling. The previous spelling was still accepted in v1.25927.0, but that release began recording a configuration warning for it, which matches what you're seeing. Rename the key in your configuration to `endUserAttribution` to use the current spelling.